The curl probes in the Zoom plugin's Team Chat preflight runbook (anthropics/knowledge-work-plugins) are three backend requests meant to be run before any browser debugging. A developer sets `TEAM_CHAT_BASE_URL` to the app's host and port, then queries the config, bot token and channel list endpoints:

```bash
TEAM_CHAT_BASE_URL="http://YOUR_HOST:YOUR_PORT"

curl -sS "$TEAM_CHAT_BASE_URL/team-chat/api/config"
curl -sS -i "$TEAM_CHAT_BASE_URL/team-chat/api/bot/token"
curl -sS -i "$TEAM_CHAT_BASE_URL/team-chat/api/channel/list"
```